`MerchantAgentConfig.approval_surface` records where a merchant agent's staged changes are approved in anthropics/commerce-agents: a portal button, a console prompt, a review queue, or none yet. A second setting decides who enforces approval, and its default is:

```python
require_host_approval=True
```

Under that setting, `apply_change` succeeds only for a change the surface marked approved, whatever is typed in chat. With `False`, a per-change approval in chat is the approval and only the model enforces it, so `/scaffold-commerce-agent` says to choose it after running the evals on the model you ship.